**Overnight batch job, nobody watching. When a Claude response comes back incomplete, do I really need logic to stitch the pieces together?**

Probably not. When a continuation exists only for error handling or incomplete-response handling, the suggested approach is to retry the request, as long as retrying carries no UX penalty. An unattended job is a likely fit for that condition. If your recovery code resends the partial output as a prefill (an unfinished last assistant message), it has to change on Claude 4.6 and later models and Claude Mythos Preview, which return a 400 error for it. Where a retry would hurt the user experience, continue from a user message:

```text
Your previous response was interrupted and ended with `[previous_response]`. Continue from where you left off.
```